Although Martin enabled project coordination for his consultancy, one group of staff reports that their projects have no coordinating conversation, and another group can't send messages to theirs.

Two other settings in Claude Desktop on third-party (3P) affect project chats, the conversations that `projectCoordinatorEnabled` turns on. First, projects have no project chat at all where `disabledBuiltinTools` lists this name:

```json
[
  "mcp__session_info__read_transcript"
]
```

Administrators add that name to turn off Claude's access between chats and tasks, so it may already be in the first group's configuration. Second, project chats take no messages when Projects are hidden by setting `projectsEnabled` to `false`. Martin checks the configuration source that applies on each device for both settings: the tool name explains a missing project chat, and `projectsEnabled` explains one that accepts no messages.